**Datadog API requests: the default and its exceptions compared**

The datadog-api skill, part of the datadog plugin in Anthropic's claude-tag-plugins repository, describes one standard request pattern for the Datadog REST API and several endpoints that depart from it.

In the standard pattern, a request goes to `${DD_API}`, which is `https://api.datadoghq.com` on US1. An organization on another site uses `us3.`, `us5.`, `datadoghq.eu`, `ap1.`, `ap2.` or `ddog-gov.com` instead. The request carries a `DD-API-KEY` header and, for nearly all endpoints, a `DD-APPLICATION-KEY` header. Any request with a body adds `Content-Type: application/json`. `GET /api/v1/org`, which returns the organization's settings and ID, has no exception noted.

| Endpoint | Purpose | How it differs |
|---|---|---|
| `GET /api/v1/validate` | Confirms the API key and returns `{"valid": true}` | No application key is required |
| `POST /api/v1/series` | Submits custom metrics | Only `DD-API-KEY` is needed |
| `GET /api/v2/api_keys` | Lists API keys | The application key must be an admin one |
| `POST /api/v2/logs` | Ingests logs | The host is `http-intake.logs.${DD_SITE}`, not `api.` |

Two of these endpoints send data into Datadog, and their exceptions are of different kinds. Metric submission relaxes the credentials, while log ingestion changes the hostname. A metric submission body looks like this:

```
{"series":[{"metric":"x","points":[[ts,val]],"type":"gauge","tags":[...]}]}
```

The two key-related endpoints sit at opposite ends: validating a key needs no application key at all, and listing keys needs an admin one.